**Model and limit fields of `ClaudeAgentOptions` (Python Agent SDK)**

`ClaudeAgentOptions` in the Python Agent SDK includes fields for the model and for limits on a query: `model`, `fallback_model`, `betas`, `thinking`, `effort`, `max_turns`, `max_budget_usd`, `task_budget` and `output_format`. Eight of these nine default to `None`. The exception is `betas`, whose default is an empty list.

```python
model: str | None = None
fallback_model: str | None = None
betas: list[SdkBeta] = field(default_factory=list)
thinking: ThinkingConfig | None = None
effort: EffortLevel | None = None
max_turns: int | None = None
max_budget_usd: float | None = None
task_budget: TaskBudget | None = None
output_format: dict[str, Any] | None = None
```